# Self-review checklist for hand-written code in anthropic-sdk-python

REVIEW.md in the anthropics/anthropic-sdk-python repository has a part titled "This repository's own rules", for reviewing hand-written code. The items below come from it. Reviewers report each failed item as Important.

- [ ] **Async code does not block.** Every blocking subprocess call, request-signing call and credential-refresh call inside an `async def` runs through `asyncify`, which comes from `_utils`, or through `anyio.to_thread.run_sync`.
- [ ] **Repeated parameters have a test.** `stream` and `parse` repeat the parameters of the generated `create`. Any hand-written method that repeats a generated method's parameters in this way has an `assert_signatures_in_sync` or `assert_overloads_in_sync` test.
- [ ] **No annotation was loosened to keep a needless check.** The rule concerns an `isinstance`, `None` or `callable` check for a case that the value's type already rules out. It is a finding when the diff keeps the check by widening the annotation, or by adding a `reportUnnecessaryIsInstance` or `reportUnnecessaryComparison` suppression. The check may stay if a wrong value would be a security problem.
- [ ] **No type was merely renamed.** An empty `BaseModel` subclass, a `TypeAlias` or a plain assignment that only gives an existing type another name passes review only when it keeps an old public name importable.
- [ ] **Errors are exported from the right module.** `src/anthropic/tools/browser.py` and `src/anthropic/tools/computer.py` export only errors specific to their own toolset, and `src/anthropic/tools/__init__.py` exports the shared ones.